Enterprise Frontier Safeguards carries beta status. Abbreviated EFS, it keeps an organization's stored Claude prompts and responses in that organization's own cloud account. It is made available under the agreement the organization has with Anthropic. Examples of such an agreement are the Internal use only terms, the Commercial Terms of Service, and the Service Specific Terms.